The instance metadata server is what makes a Google Cloud compute environment eligible for Workload Identity Federation (WIF) to the Claude API. Any environment that can reach it may request a Google-signed identity token for the service account attached to the workload. Environments with that access include:

- Cloud Run
- Cloud Functions
- App Engine
- Compute Engine (GCE)
- Google Kubernetes Engine (GKE) with Workload Identity

WIF then exchanges the token for a short-lived Claude API access token.